**One line in `SKILL.md` that costs you every earlier version**

Editing a skill's files under the Anthropic Terraform provider normally just adds a version, visible in `latest_version_id`. The frontmatter `name` in `SKILL.md` is the exception: altering it replaces the `anthropic_skill`, and replacement deletes all existing versions. The resource's `display_name` argument has the same effect. With `deletion_protection` on, which is the default, a plan containing such a replacement fails, so protection has to be turned off first for the rename to go through.